**Q: Our inspector rejected a part, but nobody can find the spec it supposedly violates. What will Claude for Manufacturing put in the report?**

It will not make up a requirement. The `ncr-writeup` skill in Anthropic's Claude for Manufacturing plugin writes the nonconformance report (NCR), the formal record that something did not meet its requirement, and it has to cite that requirement to a document and a locator. When the requirement genuinely cannot be found, the skill's instructions are to flag the NCR as blocking and list what was searched. The instruction on filling the gap is short: "Do not invent it." The NCR's row in the site's Quality Register, the page tracking NCRs run through the plugin, takes the status `blocked` when no requirement could be located.